# Checklist before putting a self-hosted Claude Managed Agents server into regular use

Self-hosted Claude Managed Agents means that you operate the server, its database, and the sandboxes. Confirm each item before people rely on the deployment.

- [ ] **A database is set up.** By default there is none, and the server holds agents, sessions, and session history in memory. A restart wipes them. With a database, that data is stored there.

- [ ] **Standard error is collected.** That's where the server writes its log. Docker, Kubernetes, and service managers collect it when the server runs under them.

- [ ] **Log export is a deliberate choice.** With `OTEL_LOGS_EXPORTER` set to `otlp`, log lines additionally go to your OpenTelemetry collector, and they can identify people.

- [ ] **Traces and metrics are turned on, if wanted.** None are recorded until the standard OpenTelemetry environment variables enable them, and they're sent only to the destination those variables name. A Prometheus endpoint is another way to expose metrics.

- [ ] **On Docker Compose, the `docker` group is reviewed.** Its members can read every session's `/workspace` files, clones of private repositories included. The files remain in a volume on the Docker host until the stack removes it, which a stopped stack doesn't do.

- [ ] **Model reply records are decided on.** These records let an administrator find the session behind a model reply. To stop them, upgrade all servers to the latest release, set `store.model_request_retention_days` to `0`, and restart the servers. The order matters, because earlier releases fail to start with the setting. Existing records are permanently deleted from the database, usually within 2 hours of the last restart, while backups keep theirs. Afterward, the server can't find a reply's session.